**My plugin needs more than on/off switches: size limits, a list of file types, a path. I believe a `.local.md` settings file can carry all that. Correct?**

Correct. The advanced configuration template in the plugin-settings skill of plugin-dev mixes booleans, numbers, quoted strings and inline lists in the YAML frontmatter of `.claude/my-plugin.local.md`:

```markdown
---
enabled: true
strict_mode: false
max_file_size: 1000000
allowed_extensions: [".js", ".ts", ".tsx"]
enable_logging: true
notification_level: info
retry_attempts: 3
timeout_seconds: 60
custom_path: "/path/to/data"
---
```

`strict_mode` and `enable_logging` are booleans, while `max_file_size`, `retry_attempts` and `timeout_seconds` are numbers. `allowed_extensions` is an inline list, `custom_path` is a quoted string, and `notification_level` takes the bare value `info`. These are sample keys for an example Claude Code plugin, and the template's markdown body restates several in words, such as a 1MB file size limit.